Staring at a JSON key file downloaded for a Google Cloud service account, a developer at a drone-mapping company wonders whether to squeeze it into an HTTP header so that Claude can use it from Slack.

It has a type of its own. The Claude Tag API (beta, Claude Enterprise organizations only) adds four types of credential to a Claude Tag Bundle, and the secret in hand decides which one applies:

| Type | Secret |
| --- | --- |
| `gcp_service_account_key` | Key file of a Google Cloud service account |
| `bearer` | API key or token sent in an HTTP header |
| `oauth2_jwt_bearer` | Private key for the OAuth 2.0 JSON Web Token (JWT) bearer flow |
| `basic` | Username and password |

The key file goes in as `gcp_service_account_key`. A service that relies on an OAuth sign-in or client secret needs a connector added in claude.ai instead.